Ross McNairn is the founder and CEO of Wordsmith, a company that makes AI-powered legal technology for in-house legal teams. McNairn is a former lawyer turned CTO. According to the Claude customer case study that Anthropic published about the company, Wordsmith serves thousands of legal teams, and its customers range from Fortune 500 companies to leading technology firms.